**Design note: automating Claude Code's question and plan approval tools**

Two Claude Code tools ask the user for a response. `AskUserQuestion` poses between one and four multiple-choice questions. `ExitPlanMode` shows a plan and requests approval before Claude leaves plan mode. We want `PreToolUse` hooks, which run before a tool call, to respond to both. For each tool the hook returns `permissionDecision: "allow"` together with `updatedInput`, inside `hookSpecificOutput`.

**Questions.** The hook reads `tool_input.questions`. Every entry holds a `question` string, a short `header` and an `options` array of `label` and `description` pairs, and it may set `multiSelect`. The hook returns the questions in `updatedInput` and adds the optional `answers` field, which maps question text to the selected label:

```json
{"Which framework?": "React"}
```

A multi-select answer joins its labels with commas.

**Plans.** Claude writes the plan to a file before the hook sees it, so `tool_input` carries the Markdown in `plan` and the location in `planFilePath`. To skip the approval prompt, the hook allows the call and sets `updatedInput` to the tool input it received. Our design makes no use of `allowedPrompts`, whose entries look like `{"tool": "Bash", "prompt": "run tests"}`, because the field is deprecated. Claude Code accepts it but ignores it.

**Keeping a copy of the plan.** A separate `PostToolUse` hook, which runs after the tool, reads the plan. The path has a different name at this stage: it is `tool_response.filePath`, whereas the input field is `planFilePath`. The content is in `tool_response.plan`.